**Dropped a truncated reply, now "each tool_use must have a single result"**

*We discard Claude's response whenever `max_tokens` cuts it off, then carry on with the next tool update. Since adopting async tools this yields a 400. What's the link?*

That discarded response was what separated two results for the same call. The Claude Messages API returns `each tool_use must have a single result` when two results for one tool call have no response from Claude between them in `messages`.

Leaving out a response that `max_tokens` cut off can create that gap, and so can leaving out an empty response. Sending two progress updates in a row (later results that say the call is still running) causes it too. Find the adjacent pair. The fix depends on the older result's kind.